**Reference briefing: tools in the Day AI Connector for Claude**

Day AI's listing in the Claude marketplace names 24 tools for its Connector, the integration between Claude and the Day AI customer relationship management (CRM) product. The tools are listed by name without descriptions. This briefing sorts 20 of them, everything apart from the search and lookup tools, into five groups based on those names.

**Records.** Three tools share the prefix `create_or_update_`: `create_or_update_person_organization`, `create_or_update_opportunity` and `create_or_update_pipeline_stage`. A fourth, `analyze_before_create_or_update`, belongs with them.

**Schema and properties.** A schema is the structure that CRM data follows, and properties are the fields within it. The tools here are `read_crm_schema`, `update_property_definition` and `create_custom_property`.

**Email and notifications.** Drafting and sending are separate tools, `create_email_draft` and `send_email`. Notifications have their own tool, `send_notification`.

**Pages, views and charts.** Pages have both `create_page` and `update_page`. Views and charts each appear with one creation tool, `create_view` and `create_chart`.

**Actions, assistant and remaining tools.** The action and assistant tools are `create_action`, `get_assistant_actions` and `update_assistant`. Three more complete the set: `open_sidebar`, `get_share_url` and `dismiss_objects`.